When a telecom's infrastructure team moved its agent server to a new hostname, it left the old hostname forwarding visitors to the new one. The network-diagnostics agents kept their original setting. Now the team is upgrading self-hosted Claude Managed Agents from 0.16.0 on Kubernetes.

That forwarding is a problem for the dispatcher, the component that manages sandboxes. After an upgrade from 0.16.0 or earlier, the new dispatcher doesn't follow redirects. If its `ANTHROPIC_BASE_URL` answers with a redirect, requests can fail. The fix is to set `ANTHROPIC_BASE_URL` to the server's final address.

The change can't be made live, because the dispatcher can delete sessions' files if this value changes while it runs. The team first stops the dispatcher and its sandboxes, leaves the servers running, and reads a session through the final address. It continues only when that request returns `200`.